`downloadRecording` is the function in the Zoom plugin's Recording & Transcription guide that saves a Zoom video recording. The webhook handler calls it for files whose `file_type` is `MP4`. It requests the file's `download_url` with axios as a stream, pipes the data into a file writer, and returns a promise that resolves on `finish` and rejects on `error`.

```javascript
async function downloadRecording(file, meetingUuid) {
  const downloadUrl = file.download_url;

  const response = await axios({
    method: 'GET',
    url: downloadUrl,
    headers: {
      'Authorization': `Bearer ${accessToken}`
    },
    responseType: 'stream'
  });

  const writer = fs.createWriteStream(`recordings/${meetingUuid}.mp4`);
  response.data.pipe(writer);

  return new Promise((resolve, reject) => {
    writer.on('finish', resolve);
    writer.on('error', reject);
  });
}
```